**Q: We'd like to run the MongoDB fraud-review notebook for Claude Managed Agents in CI, but it waits for a human reviewer. Also, is the model hardcoded?**

Two environment variables in the MongoDB Atlas cookbook for Claude Managed Agents cover this. The agent normally pauses on risky calls at the `requires_action` gate, the native human-in-the-loop pause in Managed Agents. Setting `AUTO_APPROVE=1` resolves that gate deterministically, which is intended for CI. The model is not fixed either: it defaults to `claude-haiku-5-5`, and `COOKBOOK_MODEL` overrides it. The Python notebook picks up its settings like this:

```python
MODEL = resolve_model()
AUTO_APPROVE = os.getenv("AUTO_APPROVE", "").lower() in ("1", "true")
```